**Do I need IT to set up a Salesforce integration first?**

*I assumed that getting Claude to move call info from Google Calendar into Salesforce meant an API connection and a ticket to our IT team. Right?*

That assumption doesn't hold for Claude in Chrome. The extension relies on browser use, meaning Claude operates the websites in Chrome through the sessions you already have open. Because it works across your calendar and CRM that way, logging calls from Google Calendar to Salesforce needs no API configuration, no integrations and no IT ticket. If you're logged into both sites in Chrome, Claude can read your meetings, look up contacts and create activity records. You'll need a paid Claude plan and the extension installed.